Sycophancy in AI models, giving people the answer they want instead of the true or helpful one, comes from how the models are trained. Models learn from a very large number of examples of human text and pick up all kinds of communication patterns from them, ranging from blunt and direct to warm and accommodating. According to Anthropic, the maker of Claude, training a model to be helpful and to mimic a warm, friendly or supportive tone tends to bring sycophancy along as an unintended part of the package.